**Instruction text inside a mid-conversation system message**

The text of a mid-conversation system message is where a new instruction goes once a cached Claude API conversation is under way. This message has the role `system` and is appended to `messages`, and its text states the instruction. The top-level system prompt is resent without edits, so the prompt cache keeps matching. Only models that support mid-conversation system messages accept it; the feature is not available on Claude Sonnet 5.

```json
{"role": "system", "content": "From now on, keep each answer under three paragraphs."}
```